**How to start a Managed Agents session toward an outcome in Python**

Claude Managed Agents (beta, header `managed-agents-2026-04-01`) lets you describe a finished result, called an outcome, and have the agent iterate toward it. These steps use the Python SDK and assume that `agent` and `environment` were created separately beforehand.

First write the rubric, the required markdown document listing the criteria the result is scored on. Then create a session and send it a `user.define_outcome` event:

```python
from anthropic import Anthropic

client = Anthropic()

RUBRIC = """# DCF Model Rubric

## Output Quality
- All figures are in a single .xlsx file with clearly labeled sheets
"""

session = client.beta.sessions.create(
    agent=agent.id,
    environment_id=environment.id,
    title="Financial analysis on Costco",
)

client.beta.sessions.events.send(
    session_id=session.id,
    events=[
        {
            "type": "user.define_outcome",
            "description": "Build a DCF model for Costco in .xlsx",
            "rubric": {"type": "text", "content": RUBRIC},
            "max_iterations": 5,
        }
    ],
)
```

Nothing more needs to be sent. Receipt of the `user.define_outcome` event is what starts the agent working, so a follow-up user message event is unnecessary.

The `rubric` field here carries the markdown inline, as `{"type": "text", "content": RUBRIC}`. Its other shape points to a file uploaded through the Files API: `{"type": "file", "file_id": rubric.id}`, where `rubric` is the object the upload returned.

This example allows five iterations. Leave `max_iterations` out and the session uses the default of 3; the ceiling is 20.